A dental-lab startup grabs a community-published base image for the container where its agent processes 3D scan files. The founder figures Anthropic inspects the image and confines each command the agent runs.

Neither happens on Claude Managed Agents when the environment is created with `config={"type": "self_hosted"}`. In that mode Anthropic's orchestration layer runs the agent loop, while bash, file operations and code execute on the startup's infrastructure. Anthropic is unable to verify the image or its supply chain, and it cannot sandbox tool execution inside a container it does not operate.

Those tasks fall to the operator. The startup has to vet the base image itself and harden the container: run as non-root, use a read-only root filesystem and drop capabilities. It also has to give the tool process only the privileges its work requires. With a `cloud` environment, container hardening is Anthropic's job instead.